When one part of a 3D design needs an exact size, opening Parts, selecting that part, and typing the new value sets it. To point Claude at a specific spot, click "Change," click or circle the area, and describe what should differ. Drawing a shape directly starts with "Edit by hand." A request in the chat also works for changes. All of these are editing options in Claude 3D Builds, available in beta on Pro, Max, and Ultra plans.